**Where is the cancel button on claude.ai or Claude Desktop?**

*I'm new to this and can't find how to end my plan. I paid on the Claude website. Where do I click?*

These steps cancel a Claude Pro, Max, or Ultra subscription bought on claude.ai or in Claude Desktop (Mac, Windows, or Linux):

1. Log into your account in a web browser, or open the desktop app.
2. Click your initials or name in the lower left corner.
3. Select "Settings" from the menu.
4. Go to Settings > Billing (claude.ai/settings/billing).
5. Click the "Cancel" button.

Finish at least 24 hours before your next billing date to avoid another charge. Your paid plan stays usable until the current billing period ends.